**The harness-approval gate's purpose**

The harness-approval gate belongs to the eval runner in `/claude-api hillclimb` and guards against an eval that changes without anyone realizing it. When a runner or grader file listed in `_state.json.harness_paths` is edited and the user has not run with `--approve-harness` since, the round stops, making the edit visible. Coverage extends only to the listed files, since those are the ones the gate digests. Every file that the eval command executes therefore needs an entry in `harness_paths`.